# The `performance-insights` skill in Claude Commerce Agents

Anthropic's GitHub repository anthropics/commerce-agents holds two commerce agents built on Claude: a shopping agent that a business embeds in its app for customers, and a merchant agent that its staff use to run the back office. One of the merchant agent's skills is `performance-insights`, defined in `merchant-agent/skills/performance-insights/SKILL.md`.

The skill deals with explaining performance beyond the snapshot of headline figures. Its scope is why a metric moved, which segment drove it, pace against a comparable, progress against stated goals, and breakdowns of sales, traffic, conversion or their equivalents. If the snapshot's headline figures and prior-period change already answer the question, the skill is not needed.

Its aim is an answer with a takeaway the operator can act on, the figure behind that takeaway, and the comparison it rests on. The answer also says which reads it came from.

The comparison is not fixed in advance. The skill tells the agent to choose a period that suits the question and to name it. The prior period serves a question about how the week went, the same period last year serves a swing that could be seasonal, and a before-and-after split serves a question about a particular change.

Presentation is divided between a tool and prose. Figures are shown with `present_metrics`, where every pick is a measure that a tool returned in the current conversation, together with its segment. A single date's value, a difference between two series and a projection belong in the text, alongside the comparison used and the one caveat that changes how the figures should be read. When a movement traces to something operational, the last chip is to be the hand-off to the flow that acts on it.